A statistician helping a colleague needs to show that a sum of many terms stays bounded. Adding up their sizes gives a total that grows with the number of terms, so he is close to calling it hopeless.

Pattern 22 of the verifier patterns in Anthropic's math-olympiad plugin (claude-plugins-official repository) is "Absolute-sum gives O(K); compute the mean first". Before accepting that Σₖ Xₖ = O(1) is too hard because summing |Xₖ| gives O(K), compute the mean of Xₖ over the varying parameter. He separates Xₖ into mean plus fluctuation. If orthogonality or equidistribution forces the mean to zero, he faces √K terms or better, not K terms of size 1, and should rewrite the target.

In the file's example, Weyl equidistribution gives mean(Xₖ) = 0 exactly. Σ Xₖ is then a fluctuation sum, the target becomes Var = O(1), and half the conjecture falls in one line.